An old shell profile on a laptop at a translation agency exports `ANTHROPIC_API_KEY` every time a terminal opens. The laptop's owner has just obtained a single sign-on token and is about to halt a glossary-building agent on the agency's self-hosted Claude Managed Agents server.

The terminal needs preparing first. It has to point at the self-hosted server, which the pause request addresses through `$ANTHROPIC_BASE_URL`. And because he is using a token, `ANTHROPIC_API_KEY` must be unset in that terminal and `ANTHROPIC_AUTH_TOKEN` set to the token:

```bash
unset ANTHROPIC_API_KEY
export ANTHROPIC_AUTH_TOKEN="<single sign-on token>"
```

The token has to be an administrator's or the agent creator's. His request to `$ANTHROPIC_BASE_URL/v1/agents/{agent_id}/pause` then carries `Authorization: Bearer $ANTHROPIC_AUTH_TOKEN` instead of the `x-api-key` header.